**Web tasks in Cowork with nothing to install**

Marcus, a property manager, wants Claude Cowork to look through rental listings online, and he would rather not add an extension to his browser. His business partner already has the Claude in Chrome extension and wonders which browser her own tasks will use.

Claude Cowork has a browser built into the Claude Desktop app, and it needs no installation. It is rolling out gradually, so Marcus may not see it right away. Because he doesn't use Claude in Chrome, Cowork uses the built-in browser by default for him. His partner's case is the exception: for someone who already uses Claude in Chrome, it stays the preferred browser for Cowork.

Both of them can pick either browser in Settings > Cowork > Preferred browser. The Help Center article "Use the built-in browser in Claude Cowork" has more detail.